**Reaching Claude in Microsoft Foundry from Ruby**

Teams that run Claude through Microsoft Foundry can keep writing Ruby code against the interface they know from `Anthropic::Client`. Code that depends on the Models API or the Message Batches API will not carry over, since Foundry serves neither of them. For everything else in that interface, the Anthropic Ruby SDK offers a dedicated class, `Anthropic::FoundryClient`.

```ruby
anthropic = Anthropic::FoundryClient.new(
  resource: "example-resource", # defaults to ENV["ANTHROPIC_FOUNDRY_RESOURCE"]
  api_key: "my-foundry-api-key" # defaults to ENV["ANTHROPIC_FOUNDRY_API_KEY"]
)
```